**Q: Shouldn't I just open an AI tool first and figure out what I need as I go? That seems like the fastest way to start a creative project.**

Claude Academy's AI Fluency for Creative Work course puts the steps the other way around. In its approach to Delegation, which is deciding when and how to give work to AI, the opening step is Problem Awareness. Before you reach for any tool, you should be clear about the problem you are actually solving. The other two steps, Platform Awareness and Task Delegation, follow from there. The course also names turning to AI without knowing what you want as the immediate pitfall of AI use in creative practice.